**A Claude Owner who can't get a pairing code**

Holding the Owner role in a Claude organization is not enough to link a Slack workspace for Claude Tag. The check behind `@Claude connect` looks at the sender's role in Slack, and it passes for a Slack workspace admin or, on Enterprise Grid, a Grid organization admin. One of those people should send the command. Anyone whom Slack does not report as an admin gets no code and sees "Only Slack workspace admins (or Enterprise Grid org admins) can link this workspace to a Claude organization".